Out of habit, a developer hit Ctrl+C when an agent for a moving company began recalculating the wrong set of quotes. His prompt came back, yet the agent carried on working.

He had been watching the Claude Managed Agents session in the terminal view of `ant beta:sessions connect <session-id>`, a beta command of the `ant` CLI. In that view the two exits he confused do different jobs:

| Key | Effect |
|---|---|
| Esc | Interrupts the running agent by sending `user.interrupt` |
| Ctrl+C, or Ctrl+D on empty input | Detaches the terminal; the session keeps running |

Ctrl+C therefore only closed his view. To halt the quote run, he runs the same command again, which reloads the full history of the session, and presses Esc. He can then type a corrected instruction and send it with Enter.